**Worked example: from a business name to store products with the Squarespace plugin**

The Squarespace plugin, found in the Claude marketplace at claude.com/marketplace/plugins/squarespace, lets a user look for a domain name for a new idea and manage a Squarespace store's orders, products and customers from inside Claude. This example follows an imagined potter who sells on Squarespace and is planning a new line of work.

She starts with the name. She describes the new line to Claude and asks for name ideas that fit her business, then picks a favorite and asks whether the matching domain is available and what it costs. The plugin supports both requests, and its domain tools are `squarespace_generate_domain_names` and `squarespace_search_domains`.

Next she turns to her catalog, where she wants to add a mug, a pottery lesson and a gift card. The plugin has one creation tool per product type, so her three items line up with three different tools:

- The mug is a physical item, which matches `squarespace_create_physical_product`.
- The lesson is a service, which matches `squarespace_create_service_product`.
- The gift card matches `squarespace_create_gift_card_product`.

Finally, she wants to review what is already in the store and change one item. For products that exist, the plugin lists `squarespace_query_products`, `squarespace_get_product` and `squarespace_update_product`. These three names do not vary by product type, unlike the creation tools she needed earlier.